**Unknown keys, invalid values and older Claude Desktop releases**

A key name that Claude Desktop doesn't recognize has no effect when a server delivers it, while a bad value for a real key is riskier because it can switch a restriction on. Names must therefore match the managed-configuration names exactly, and devices older than Claude Desktop 19.28495.0 need the earlier name of any key that has one. These rules govern the bootstrap response: the JSON object, served as `200 OK` with `Content-Type: application/json`, in which a bootstrap server returns a user's settings using keys from the published response schema.